Several tool calls go by, and the user's screen shows nothing new. On a platform with mid-conversation system messages, the harness can step in at that point and place one line after the newest tool results: "The user hasn't heard from you in a while: say in a few words what you're doing, then continue." Anthropic tested this progress reminder with Claude Fable 5.2 on multi-turn coding tasks, where the longest quiet period fell by about half at no noticeable cost in tokens or time.